One Google Cloud project per untrusted workload is the isolation rule for self-hosted Claude Managed Agents (beta) sandboxes on Claude Models on Google Cloud (Anthropic managed). The rule keeps untrusted workloads apart in a way that separate workspaces inside a single project do not. A worker's IAM role applies to every workspace in its project, so dividing workloads by workspace leaves what the worker can reach unchanged.